**If our Owner leaves Send file content off, what is left for my Inference hooks server to judge a file by?**

The rest of the frame, including the labels. `sensitivity_labels`, the object that reports Microsoft Purview labels, doesn't depend on whether `content` holds the file. A frame can carry `"content": {"type": "not_sent", "reason": "not_enabled"}` and still list labels under `found`.

With `not_sent`, your AI security server applies its own policy to what remains: the labels, `file_name`, `media_type`, `size_bytes`, `actor`, and `source`. Deciding from the labels alone is one option. Remember that the caller chooses the file name and can influence the media type and size, and that anyone who can edit the file can change a label. File checks are a beta feature of Inference hooks, which only Claude Enterprise organizations can use.